**Q: I've always waited for Claude Code to finish its turn before touching permission rules or adding another directory. That's required, right?**

It stopped being required in Claude Code 2.1.234 (August 17, 2026). That release let you open `/permissions` while Claude is working, and rule changes made there applied to the rest of the current turn. It also allowed adding a directory mid-turn:

```
/add-dir <path>
```

The same release let several dialogs open in the middle of a turn in the fullscreen TUI (terminal user interface): `/add-dir`, `/autocompact`, `/theme`, `/help`, `/config` and `/advisor`. That dialog list was given specifically for the fullscreen TUI.